`client.beta.organization.analytics` is the Python SDK accessor under which the Claude Admin API places usage and cost analytics (beta). Its `usage` and `cost` sub-resources have one method apiece, `list`. The Claude Enterprise Analytics API shares the `.analytics` accessor, but it is a separate API from the Usage and Cost Analytics API that these two sub-resources belong to.

```python
usage = client.beta.organization.analytics.usage  # offers list
cost = client.beta.organization.analytics.cost    # offers list
```